**Q: How widely was generative AI used inside TELUS? Numbers, please.**

Anthropic's TELUS customer story gives three adoption figures. A total of 57,000 TELUS team members were actively using generative AI in their work. Team members across all departments had created more than 13,000 custom AI solutions. Engineering teams were shipping code 30% faster.

Jaime Tatis, Chief AI Officer at TELUS, cited the same numbers: "In just a couple of years, we've transformed how 57,000 team members work — with teams creating over 13,000 custom AI solutions and engineering shipping code 30% faster." These figures reflect what was reported at the time of the story, which described the count of custom solutions as still growing.